**Which ledger supplies the totals when two are connected**

With two ledgers connected at once, a business snapshot needs one to serve as the source of record for totals, and in Anthropic's small-business plugin the owner is the one who names it. No product ranks above the others by default, because MYOB, NetSuite, QuickBooks, Xero and Zoho Books count as peers, each able to feed the Cash & Finance section. This rule belongs to the plugin's business-pulse skill, which produces the one-page snapshot.